**Where a C# request names its model**

Rashid is reviewing a colleague's C# code that summarizes maintenance logs for an elevator repair firm. He wants to see which Claude model handles the logs, and he looks first at the line that creates the client, where no model appears.

In the Anthropic SDK for C# (the `Anthropic` NuGet package, version 10 or later), the model can be chosen on the request. `MessageCreateParams`, the object describing a message request, has a `Model` property that takes a value such as `Model.ClaudeOpus5_6`:

```csharp
using Anthropic;
using Anthropic.Models.Messages;

AnthropicClient client = new();

MessageCreateParams parameters = new()
{
    MaxTokens = 1024,
    Messages = [new UserMessageParam("Summarize this log.")],
    Model = Model.ClaudeOpus5_6,
};

var message = await client.Messages.Create(parameters);
```

Rashid finds his answer on the `Model = Model.ClaudeOpus5_6` line, next to `MaxTokens` and `Messages`.